**Q: We already keep a template skill for our branding in the skills directory. Am I right that the Investment Banking plugin's `/one-pager` command looks for it before building anything?**

That's right. Before the company profile slide is built, the `/one-pager` command in Anthropic's anthropics/financial-services repository tells Claude to check the skills directory for existing template skills:

```bash
ls skills/ | grep -E "ppt-template|brand-guidelines"
```

The check matches names containing `ppt-template` or `brand-guidelines`, such as the command's own examples `techcorp-ppt-template` and `gs-brand-guidelines`. When matches exist, Claude lists the available templates and asks which one to use, or whether you want a clean professional format. It then loads the template you choose with `skill: "[template-name]"`.